A student building a TypeScript app with Claude Code often learns that something broke only hours after the change that broke it. He wants type mistakes and failing tests to show up right after each edit.

The claude-automation-recommender skill in the claude-code-setup plugin scans a codebase and recommends hooks, which are commands that run automatically on Claude Code events. Its quick reference has two rows for his case. When a project contains `tsconfig.json`, Claude is told to recommend a type-check-on-Edit hook. The hooks reference describes it as a PostToolUse hook that runs this command to catch type errors immediately:

```
tsc --noEmit
```

When a project has a test directory, such as `__tests__/` for Jest or `tests/` for pytest, Claude is told to recommend a hook that runs the related tests on Edit, giving immediate test feedback. The skill only analyzes and recommends, and leaves his files unchanged.